"My call just didn't work" is the whole text of many tickets reaching a helpdesk lead, and her agents spend a long time trying to recreate each problem. The partner-built Zoom plugin for Claude, found in Anthropic's knowledge-work-plugins GitHub repository, has a probe-sdk skill whose Support/Triage Diagnostic Capture scenario is aimed at this.

The approach has three steps. First, the final diagnostic report from the Zoom Probe SDK is collected for helpdesk workflows. Second, that report is attached to the support ticket, with the stated purpose of reducing reproduction time. Third, the report is compared against a known-good baseline by browser/OS cohort, that is, against healthy results from the same browser and operating system group. Her agents would open a ticket with diagnostic data already attached and a matching baseline to check it against.